A freelance developer has been asked by a climbing gym whether Claude could work with the gym's ticketing data, which lives in quinbook. Before recommending anything, he wants to know what kind of software would sit between the two systems. The Quinbook plugin in the Claude marketplace is the piece he is looking at, and its listing states what it is: an "MCP server exposing the quinbook API." In other words, the plugin is a server that makes quinbook's programming interface available to Claude in the form of tools. These fall into two groups. Read tools retrieve slots, orders, coupons and contacts, while write tools act on the cart, the order lifecycle and contacts. The developer can therefore tell the gym that the connection runs through an MCP server built on the quinbook API.